**`create_message` content in a flagged message read**

`create_message` is a `type` that `details.content` can have when you read a flagged message with the Safety Cases API (beta). That content holds the stored `request`, with fields such as `model`, `max_tokens` and `messages`, and the stored `response`. The enclosing `details` object also names the `message_id` and `model`. A `response` of `null` means no response was stored.

```json
{
  "type": "create_message",
  "request": {
    "model": "claude-opus-5-6",
    "max_tokens": 1024,
    "messages": [{ "role": "user", "content": "Hello, Claude" }]
  },
  "response": null
}
```